A researcher writing up agent experiments needs the exact conditions under which one variant was scored, so that a reader can tell what was measured and with which model.

For the v1 variant of the support-desk "as-tool" run in anthropics/single-agent-loop-kit, where `diagnostics` was called as the `diagnose_device` tool, the evaluation command was:

```
python3 evals/run_eval.py --variant v1 --reps 2
```

It ran on 2026-10-09, from 13:50 to 14:06 UTC, on claude-opus-5, and finished with 0 harness errors. The `--reps 2` flag matches the run's README, which says v1 was two reps of every task. At that time the eval had seventeen tasks, t01 to t17, and the run is scored on those seventeen.